The budget for measuring covers the testing in a measured search, the staged eval comparison of latency changes for a Claude API workload. It is stated in dollars and in time, and it can fund either the whole plan or a smaller plan that says what it leaves out. If the plan grows past what was approved, it goes back to the user with what fits and what would be left out. With nobody available to ask, the plan is cut to fit and the report says so.